Priya leads a small payments team that turns on GitHub auto-merge for nearly every pull request. One morning she finds a merged change that nobody approved.

Claude Approvals posts a check on GitHub pull requests, following a policy file in the repository. When that policy doesn't require a person's approval, auto-merge or a merge queue can merge a change without anyone acting. Priya adds this rule to a root policy file that she enforces, then makes the **Claude Approvals** check required in GitHub:

```yaml
# .claude/approvals.yml
version: 1
rules:
  - purpose: "A change takes one person who isn't an author."
    paths: ["**"]
    nested: inherit
    verdict:
      claude: comments
      seats: [{ count: 1, from: [humans, "!pr/authors"] }]
    advisory: [claude/code_review]
```

The rule asks for one non-author on every path. A machine user (an account that a script or agent drives) can fill a `humans` seat unless its login is excluded. A repository rule can also replace an organization policy's rules, even stricter ones, unless `nested: inherit` is set on them first.